**Didn't Tasklet's CEO predict that 2026 would be the year of coding agents?**

Not quite. Andrew Lee assigned coding agents to the previous year. In Anthropic's case study on Tasklet, he said, "2025 was the year of coding agents." His forecast for the following year was different: "We think 2026 will be the year of general purpose knowledge work agents." The second statement is a prediction from Lee, whose company builds cloud agents on Claude for business tasks such as email triage and revenue reconciliation.